**How to Set Up and Start Using the Dropbox Plugin for Claude**

Getting started with the Dropbox plugin, which appears in the Claude plugin marketplace, takes three setup steps followed by ordinary conversation.

1. **Install the plugin.** Its marketplace page has an "Add to Claude" link.
2. **Complete Dropbox OAuth when prompted.** OAuth is the authorization step that connects the plugin to your Dropbox account.
3. **Review the requested permissions.** The listing states that the plugin respects the Dropbox permissions you already have, and that Claude works only with files you can already access.
4. **Ask in plain language.** Describe what you want in an everyday sentence.

The marketplace listing offers five sample requests to show the style:

- "Find the Q4 planning deck in Dropbox."
- "Summarize this Dropbox file and tell me when it was last modified."
- "Create a shared link for the Launch folder."
- "Create a Dropbox file request for vendor invoices."
- "Review duplicate exports in this folder and ask before deleting anything."

These samples show a few patterns you can reuse. The second one joins two tasks in a single sentence, a summary and a last-modified date. The fourth refers to a file request, a Dropbox feature for collecting uploads. The fifth puts a condition into the request itself: it tells Claude to look over the duplicate exports and to ask before deleting anything.